`values.yaml` configures the Helm install of a Claude Enterprise MCP tunnel. It carries the tunnel ID in `tunnel.id`, the domain in `tunnel.domain`, and name-to-URL routes under `gateway.config.routes`. No token is written in it: `tunnel.connectTokenSecret` and `certificates.setupTokenSecret` hold Secret names.

```yaml
tunnel:
  id: tnl_01...
  domain: abc123.tunnel.anthropic.com
  connectTokenSecret: tunnel-connect
certificates:
  setupTokenSecret: tunnel-setup
gateway:
  config:
    routes:
      docs: http://docs-mcp.example.corp:8080
      search: http://10.0.12.7:9000
```